**Code review: a session summary helper for Managed Agents**

A teammate submitted this TypeScript helper, which summarizes a Claude Managed Agents session object already returned by the API:

```ts
function summarize(session) {
  console.log(`Cost: $${session.usage.list_cost.amount}`);
  console.log(`Time with any thread running: ${session.stats.active_seconds}s`);
}
```

**Cost is overstated a hundredfold.** `usage.list_cost` is `{amount, currency}`, and `amount` is an integer string in cents. An amount of `"1200"` would print as $1200 when it means $12.00. Convert the string to a number and divide by 100. The label should also say "list cost", because the figure prices consumption at public list rates.

**The time field does not match its label.** `stats.active_seconds` adds up the time of every thread, so concurrent threads are each counted. The label describes `usage.active_seconds`, which measures time with at least one thread running and counts overlap once.

```ts
function summarize(session) {
  const { amount, currency } = session.usage.list_cost;
  console.log(`List cost: ${(Number(amount) / 100).toFixed(2)} ${currency}`);
  console.log(`Time with any thread running: ${session.usage.active_seconds}s`);
  console.log(`${session.id} "${session.title}" is ${session.status}`);
}
```

**A caution about repeated calls.** `usage` is cumulative. Adding up several snapshots of one session would count earlier consumption again. The same applies to its token counts and to `server_tool_use`, which counts web search and fetch requests.

The added last line uses `id`, `title` and `status`. Expect `status` to be `idle`, `running`, `rescheduling` or `terminated`. Other fields available for a fuller summary include `environment_id`, `agent`, `resources`, `metadata`, `budget` and the ISO 8601 timestamps.